An e-signature product needs to place signing boxes on lease agreements. The developer uploads each PDF to Claude, asks where the signature lines are, and cannot find a scale factor that puts the boxes in the right spot.

The Claude API rasterizes PDF pages server-side, meaning it turns them into pixel images, at sizes the developer doesn't control. Coordinates refer to those images, so they can't be reliably mapped back to the page.

When positions matter, he should rasterize the pages himself and send them as images. He then knows each page's pixel dimensions. A page image within the model's limits (2576 px and 4784 visual tokens for Claude 4.7 and later models, 1568 px and 1568 tokens for all others) is not resized, so the returned coordinates match it directly and can be converted to page positions in his code.